**Domain, as defined for a Linked billing app**

For a Linked billing app in the Claude Platform OAuth beta, a domain is a hostname with any leading `www.` removed. The app's own domain comes from its homepage, so a homepage at `https://www.example.com` gives the domain `example.com`. A domain becomes proven through a DNS TXT record that the Claude Console supplies and checks. Once proven, it covers itself along with its subdomains, and it stays proven.